# Troubleshooting an Agent Skill: Format, Steps and Repeated Work

These entries cover problems that appear while iterating on an Agent Skill, whose core instructions live in `SKILL.md`.

## Reports come out in the wrong shape

Show the structure. Under a heading such as "## Report structure", write "Use this template, adapting sections as needed for the specific analysis:" and follow it with a markdown block of placeholders. The block holds `# [Analysis Title]`, then `## Executive summary` for a one-paragraph overview of key findings, `## Key findings` for bullets with supporting data, and `## Recommendations` for numbered, specific actionable recommendations.

## A template loads on runs that never use it

Inline placement in `SKILL.md` suits short templates. Move a long template, or one needed only in certain cases, into `assets/` and reference it from `SKILL.md`, so that it loads only when needed.

## The agent skips a step

Turn the workflow into checkboxes under "Progress:", each naming its script or file. A form processing skill looks like this:

```markdown
Progress:
- [ ] Step 1: Analyze the form (run `scripts/analyze_form.py`)
- [ ] Step 2: Create field mapping (edit `fields.json`)
- [ ] Step 3: Validate mapping (run `scripts/validate_fields.py`)
- [ ] Step 4: Fill the form (run `scripts/fill_form.py`)
- [ ] Step 5: Verify output (run `scripts/verify_output.py`)
```

## The agent rebuilds the same logic every run

Compare execution traces, the records of what the agent did, across your test cases. You may find it independently writing chart-building code, a parser for a specific format or an output validator each time. Treat that as the cue to write one tested script and bundle it in the skill's `scripts/` directory.